**A CI matrix that still tests interpreters older than 3.10**

A project calling the Claude API may still declare and test Python versions below 3.10. Those versions fall outside what the `anthropic` SDK supports once the dependency moves from 0.x to 1.x. Dropping them is the owner's call, so keep that edit apart from the renames and call-site fixes. The requirement to match in both the manifest and CI is Python >= 3.10.